AI fluency for nonprofits is a course offered alongside Claude for nonprofits. It covers three areas: responsible AI adoption, practical use examples, and guidance on implementing AI across an organization. The course includes a shareable completion badge. Small organizations getting started with Claude are pointed to it, together with the use case library.